An IT administrator supports a team whose machines run a Claude Code release older than v2.1.323. Two internal mods both draw above the prompt, yet only one ever shows, and its author insists the code has no errors.

Before v2.1.323, every mod shared a single drawing in the band above the prompt. A mod that ran earlier replaced a later mod's drawing whenever it returned a tree that left out the result of `next(e)`.

Updating Claude Code is one remedy, since from v2.1.323 each mod gets its own row. The other is to ask the earlier mod's author to place the result of `await next(e)` among the children of a `Box` in its tree, which keeps later mods' drawings. That `Box` and any `Box` around it must also avoid `width`, `height`, `minWidth`, `minHeight`, `position`, `top`, `left`, `right`, `bottom`, `display`, and `overflow` props.